`self.session_memory` holds the compacted conversation in the `InstantCompactingChatSession` class of the Claude Cookbook's Python recipe "Session memory compaction". It starts as `None` and receives the summary once a background thread has generated it. Keeping the summary in memory is a choice made for the demo. In production, the cookbook says, you would write it to a file such as `session_memory.md`.

```python
# Session memory state
self.session_memory = None
```